# Tabletop exercise: what happens if we revoke our Claude Platform encryption key?

**Setup.** A Claude Platform workspace stores data in customer-owned storage (a bucket the team owns) and has a customer-managed key (CMEK) attached. That key sits in the team's key management service, Anthropic encrypts the team's data with it, and it has already taken effect. At 09:00, an engineer disables it.

**09:00 to about 10:00.** Requests may keep succeeding. Failures begin up to an hour after the key is revoked or disabled.

**From about 10:00.** Requests to the workspace fail, and Anthropic can no longer decrypt what the key protects.

**In the bucket.** Sealed Safety Data, one type of data kept there, carries two layers: Anthropic encrypted the content under the customer-managed key before writing it, and the storage service encrypted the object again under the bucket's own key. With the customer-managed key out of action, Anthropic can't decrypt that content, regardless of what happens to the bucket's key.

**What stays as it was.** No data is deleted by disabling the key. Earlier reads aren't undone. A small set of records remains outside the key.

**Twist: the engineer deletes the key instead.** A disabled key can be re-enabled, but deletion can't be undone.

**Debrief.** Anthropic recommends doing this reading before attaching a key at all, because attachment is permanent and a key turns off some features. The three topics are which features a key turns off, what the key encrypts, and what revoking or disabling it does.